The migration checklist at a real-estate listings site ends with a tidy last item: "delete old storage." The site's agent writes property descriptions from uploaded photos on a self-hosted Claude Managed Agents server, and the team is switching where those photos are kept.

That last item should be removed. The photos live in the file store of the Files API (in preview on self-hosted servers), which is a bucket or, for servers on one host, a directory. Files stay in the store where they were first stored, so changing stores doesn't relocate them. An operator who changes stores should keep the earlier one.

A database backup is no substitute, because it doesn't include file contents. If the earlier store is a bucket, the server can still read it while it has access. If it is a directory, those files return a `500` error until the server is changed back.